Background checks count against a plan's usage limits in Anthropic's always-on agent, and bigger jobs like a deck or a financial model take more model turns and more background work. Usage therefore differs from that of a typical conversation. For the duration of the research preview, those limits are the same ones the rest of Claude draws on, shared with Claude Duet.